**When retained Claude data can outlast 30 days**

A flag from Anthropic's automated trust and safety systems, or a legal requirement that Anthropic keep the data, can cause a retained prompt or output to stay past 30 days. These cases are rare. In all others, deletion happens automatically once the 30 days pass. This is the deletion rule of the retention policy for covered models, which applies from June 9, 2026 to Mythos-class models and to future models of similar capability that Anthropic designates.